**MCP servers when an agent file runs as the main session**

Launch Claude Code with `--agent`, or pick an agent through the `agent` setting, and the MCP servers defined inline in that agent's file connect at startup next to those from `.mcp.json` and settings files. The trust rule for the agent file's folder still governs them. In `/mcp`, an HTTP or SSE server you have used previously may appear as `cached` instead. These servers come from the `mcpServers` field, which also takes effect when the Agent tool or an @-mention spawns the file as a subagent.